The short label on a new row in Claude Code agent view (research preview) is not something you have to supply. A Haiku-class model writes it from the prompt that started the session, and `Ctrl+R` replaces it with a name of your own, which then appears on the row. To get such a row, describe the task in the field at the bottom of the `claude agents` screen, paste in a screenshot or diagram if the task needs one, and press `Enter`. That action is called dispatching, and it creates a background session.